Showing how full the model's entire context window is takes a small calculation in a Claude Code status line script. From v2.1.336, a local session measures `context_window.used_percentage` against the auto-compact window whenever auto-compact is on, so that field answers a different question. Compute `total_input_tokens * 100 / context_window_size` instead. With 15500 input tokens and a 200000-token window, the result is 7.75.

```bash
jq -r '.context_window | .total_input_tokens * 100 / .context_window_size'
```